# Design note: protecting MCP connector authorization in Claude's Office add-ins

**Context.** A user of the Claude for Microsoft 365 add-ins authorizes an MCP (Model Context Protocol) connector through the OAuth 2.0 authorization-code grant. The identity provider returns a one-time code to a callback page on `pivot.claude.ai`, and the user pastes it into the add-in. Three mechanisms guard this flow, each at a different stage.

**1. The code is useless without a local secret.** The add-in uses PKCE, Proof Key for Code Exchange. It generates a random value, the verifier, on the user's machine and keeps it in browser session storage. When sign-in starts, the identity provider receives only the verifier's SHA-256 hash. At exchange time the token endpoint demands the original verifier and rejects any request that lacks it, so someone holding only the code cannot turn it into a token.

**2. The sign-in must be one that this add-in started.** Before sign-in, the add-in generates a random `state` value and stores it locally. It then verifies that the `state` pasted back is the same, and it rejects any mismatch. The check stops an attacker from tricking a user into completing a sign-in that the attacker initiated.

**3. Tokens stay in the sandbox and go to one recipient each.** Once the exchange succeeds, the access token and refresh token live in browser storage inside the Office add-in sandbox. The access token is presented only to the endpoint it was issued for, which here is the MCP server (for a Vertex AI sign-in, it is the inference endpoint). The refresh token is presented only to the OAuth token endpoint. Neither token is ever sent to `pivot.claude.ai`.